Signing an organization user out and removing that user are handled by different requests. The sign-out is a POST to `/v1/organizations/users/{user_id}/sign_out`, whose awaited result is a `BetaOrganizationUser`. The removal is a DELETE on `/v1/organizations/users/{user_id}`, whose awaited result is a `UserRemoveResponse`. The Anthropic Rust SDK names them `sign_out` and `remove` and places both on the beta resource `client.beta().organization().users()`.

```text
sign_out(UserSignOutParams)  -> BetaOrganizationUser
remove(UserRemoveParams)     -> UserRemoveResponse
```